**`search_meetings` and `recordings_list` Compared**

Two tools on the main Zoom MCP (Model Context Protocol) server return paged results, according to the tool reference in the Zoom plugin of the anthropics/knowledge-work-plugins repository. `search_meetings` is a read-only tool for semantic meeting discovery, while `recordings_list` lists the cloud recordings of a user.

| | `search_meetings` | `recordings_list` |
|---|---|---|
| Scope (permission) | `meeting:read:search` | `cloud_recording:read:list_user_recordings` |
| Required parameter | none | `userId` |
| Keyword | `q` | none listed |
| `from` and `to` | UTC datetimes | start and end dates |
| Default `page_size` | 50 | 30 |
| Maximum `page_size` | 300 | 300 |
| `next_page_token` | expires in 15 minutes | pagination token |

The sharpest difference is what each call must supply. A meeting search has only optional parameters. A recordings call has to identify a user, and user OAuth commonly accepts the value `me`:

```json
{
  "userId": "me",
  "trash": true
}
```

Setting the boolean `trash` includes trashed recordings. The recordings tool has three more optional filters that the search tool does not list: `meeting_id`, an integer that filters by meeting number; `trash_type`, a trash filter category; and `mc`, an additional recording filter flag from the live schema.

A developer who expects a plain `list_meetings` tool alongside these two should know that the server did not expose one in the probe behind the plugin's reference. The same probe found none of the other older inferred names the reference cites either: `get_meeting`, `create_meeting`, `get_user_profile`, `list_available_tools` and `get_tool_details`.